A vice president of clinical development must decide which staff to invite to a demo of Claude linked to Medidata. She has a long org chart and room for only a few people.

The Medidata connector in Claude is intended for four roles. Clinical Feasibility Leads or Strategists define global site criteria, analyze historical data, and validate that the proposed site list aligns with recruitment goals and protocol requirements. Study Managers review final site recommendations and act as the final decision-makers for site approvals. Site Selection Managers or Specialists build preliminary site and investigator lists and turn feasibility survey responses into ranked selection packs for sponsor review. Country Managers validate proposed site lists through local networks and oversee local Site Qualification Visits. For a demo of Site Ranking, her company needs a subscription to Medidata's Intelligent Trials/Study Feasibility application.